# Worked example: moving a team to a new default model in Claude for government

An organization owner runs a self-managed seat tier called Analysts (a tier the organization created, which sets its users' Claude models and spend limits). She wants analysts to start their Claude Desktop work on a different model.

**Step 1: allow the model.** She goes to **People > Tiers**, opens Analysts, and adds the model under **Allowed models** in the **Edit** form. Edits to allowed models, like edits to spend limits, take effect immediately for every user on the tier. She leaves the spend limits alone: lowering one would block anyone already over the new amount on their next request, until the limit resets.

**Step 2: set the default.** The **Default model** must come from the tier's allowed models, so she can now select it. New chats, tasks, and Code sessions in Claude Desktop start on it, but only for analysts who haven't picked a model or effort level in the model picker.

**Step 3: cover every new session.** Wanting all new chats, tasks, and Code sessions to begin on the default, she selects **Always start with the default model**. It requires a **Default model** and Claude Desktop 2.110.0 or later.

**What analysts see.** Steps 2 and 3 are not immediate. They arrive when Claude Desktop next refreshes its configuration, and the new default appears the next time each analyst starts the app. Analysts who have Claude Desktop open are prompted to restart because the **Default model** changed. For a future tier, she can avoid that prompt by setting the default before its users first open Claude Desktop.